After switching its review bot to Claude Opus 5, a team building fleet-tracking software notices that the bot's reports are thin. A genuine off-by-one error in a mileage calculation went unmentioned. The review prompt still carries two lines added long ago to cut noise: "only report high-severity issues" and "be conservative."

Those lines are the likely cause. Claude Opus 5 might follow such instructions literally and report less. The fix has two parts. First, the developer removes the restricting lines and asks Claude Opus 5 to report everything it finds. Second, a separate pass filters that list down to what engineers should see. Asking for everything is workable because the additional findings of Claude Opus 5 are mostly real issues rather than false positives.